**How to recognize a Get Cost Over Time request in existing code**

A developer reviewing an integration with the Claude API may come across a call to `/v1/organizations/analytics/cost_report` and need to work out what it does. These steps identify it.

1. **Read the path.** After the `/v1` prefix come `organizations`, then `analytics`, then `cost_report`. This is the Cost Report endpoint, which belongs to organization analytics in the beta portion of the Claude API reference. The request path uses the plural `organizations`, while the address of the documentation page uses the singular: `/docs/en/api/beta/organization/analytics/cost_report` on platform.claude.com.

2. **Check the method.** The documented HTTP method for this path is GET, and the operation is called "Get Cost Over Time."

   ```
   GET /v1/organizations/analytics/cost_report
   ```

3. **Interpret the result.** What comes back is cost over time for a date range, and the currency is US dollars (USD).

4. **Note the status.** Anthropic's documentation marks Get Cost Over Time as Legacy by opening its description with "[Legacy]." A review comment on the call should mention that tag along with the endpoint's beta placement.